**Q: How often should my device check Zoom for the token, and can I pass the number Zoom gives me straight into a JavaScript timer?**

Follow the `interval` value returned by Zoom's `/devicecode` endpoint, which is usually 5 seconds; a device using the Device Authorization Flow must respect it. Don't hand it to a timer unchanged, because the value is in seconds. The Zoom plugin's example multiplies it by 1000 to get milliseconds before using it with `setTimeout`:

```javascript
const pollInterval = interval * 1000; // Convert to milliseconds
let currentInterval = pollInterval;
```

With an `interval` of 5, the device waits 5000 milliseconds between token requests. The `currentInterval` copy is the one that grows if Zoom later returns `slow_down`.